Halfway through drafting a long study document with an AI tool, a medical writer has to close her laptop and catch a train. She wonders whether she will be starting from zero tomorrow. With the Clinical Trial Protocol skill in the Claude for Healthcare plugin (GitHub repository anthropics/healthcare), she does not have to. The skill has a modular, waypoint-based architecture. The protocol is developed in modules so that the work stays within output token limits, and an interrupted workflow can resume from any step. Each step has its own output file. If she stopped after the Foundation step, which writes `02_protocol_foundation.md`, she can continue with the Intervention step, which writes `03_protocol_intervention.md`. A final step, Concatenate, combines all the protocol sections into `protocol_complete.md`.